**How do I check that my Claude Desktop bootstrap settings work before I push them through MDM?**

*Our bootstrap server signs users in through our own OIDC provider with PKCE, and I've filled in the fields on an admin workstation. What comes next?*

Click **Sign in** on the **Bootstrap config URL** card, found in the **Source** section of Claude Desktop's configuration window. That test runs against the values you typed. After you authenticate, the card lists the keys returned by your bootstrap server, the HTTPS endpoint that hands out each user's configuration. Next, click **Export** and pick the format your MDM takes, for example `.mobileconfig` or `.reg`. ADMX is the exception: an ADMX template carries no values, so you enter them yourself in your management console.